Calling Claude, downloading a web page and parsing its HTML take three Python packages: `anthropic`, `requests` and `beautifulsoup4`. One command installs all of them:

```python
%pip install anthropic requests beautifulsoup4
```

`BeautifulSoup` is then imported from `bs4` and `Anthropic` from `anthropic`, alongside `json` and `requests`. After the imports come the client and the model constant:

```python
import json
import requests
from anthropic import Anthropic
from bs4 import BeautifulSoup

client = Anthropic()
MODEL_NAME = "claude-haiku-5-5"
```

These lines form the environment setup of the April 2024 Claude Cookbook recipe on extracting structured JSON with tool use.